Routines in Claude Tag are scheduled work that Claude carries out, and a morning brief is a typical example. You can set one up in a direct message (DM) with Claude. A routine created for yourself in a DM posts to you alone, which matches the purpose of the DM: personal work on your own data that is not posted to any channel.